Every Friday, the technical lead of an architectural visualization studio asks eight developers to type into a shared spreadsheet how much they used Claude Code that week. Half of them forget. All eight sign in through the studio's claude.ai Team plan, and the lead wants numbers without chasing people.

The Analytics dashboard in claude.ai is the fit. It is available on Team and Enterprise plans and tracks Claude Code usage from people who sign in with those subscriptions. The guide "Track team usage with analytics" at https://code.claude.com/docs/en/analytics covers it.

The Claude Code Analytics API would not help. Subscription usage is attributed to the claude.ai organization, and that API does not return it. It is also part of the Admin API, which isn't available to organizations on the claude.ai Team plan. The similarly named Claude Code Analytics dashboard in the Claude Console is a separate page from the one in claude.ai.